**An old review prompt, a new model, fewer reported bugs**

An engineer swaps Claude Sonnet 5 into an automated reviewer without touching the prompt, and the fraction of known bugs reported (recall) falls. The prompt deserves inspection before the model is blamed. If it says "don't nitpick," "be conservative," or "only report high-severity issues," Claude Sonnet 5 might be honoring those limits more closely than the earlier model for which the setup was tuned. The likely explanation is a harness effect, meaning that the setup causes the drop and capability has not regressed.